DataHub's MCP server includes tools that concern proposals and lifecycle stages. The DataHub plugin's listing in the Claude marketplace names these among them:

```
list_pending_proposals
accept_or_reject_proposals
propose_create_glossary_term
propose_lifecycle_stage
list_lifecycle_stages
```

Two of the tools start with `propose_`, two start with `list_`, and the remaining one is named for accepting or rejecting proposals.